People who want to give to a nonprofit while staying inside a conversation with their AI assistant can use a plugin from the Claude marketplace that connects the assistant to nonprofits on the Fundraise Up platform. That plugin is called Fundraise Up for Donors, and its tagline states the aim directly: "Give to a nonprofit without leaving the conversation".